**Our maintenance window is running short and the pre-upgrade dump complained about something minor-looking. Can we push on with the self-hosted Claude Managed Agents upgrade and redo the backup later?**

No. Any error from the backup command makes that backup unusable, however small the message looks. Find the cause, fix it, and take the backup again before you continue.

Later is too late, because the upgrade includes a migration, a database schema change that can't be undone. Rolling back might require restoring a backup, so you need a good one from before the new release starts.

Once the command finishes cleanly, you also have the option of testing the backup to confirm that it loads. The rule is the same on Kubernetes and on Docker Compose.